If Claude isn't following a project's instructions after the project was imported from Claude for Government Web into Claude Desktop, the instructions may still be waiting for your acceptance. Open the project and find the notice on its page. From Claude Desktop 1.25927.0 on, imported instructions are held until accepted; earlier versions apply them immediately. To edit and save them, click **Review instructions**, and to take them without changes, click **Use as is**.